The developer of a coffee roaster's wholesale portal wants IDs for all claude.ai projects that the company used since spring, and he hopes one download will do it.

**Export CSV** on the spend by project or tag page (**Organization settings** in claude.ai, at claude.ai/admin-settings/usage/projects) gets him part of the way. It covers both kinds of project, classic projects and projects in the new projects experience. It lists only those with spend in the period that he chooses, and that period goes back 30 days at most. A project with no spend in that window is absent.

He needs a role that can view spend by project, and he groups by project to get the **Project ID** column. Any project that isn't open to the whole organization shows **Private project** where its name would be.